Six months after release, marketing tells Dmitri that the product is now called "Spend Desk" and asks him to update the label people see on the company's Claude plugin. His first thought is to search for `expense-reports` in the manifest and replace it.

He should leave that value alone. The `name` field in a Claude plugin's `plugin.json` is the plugin's permanent identity: people install the plugin and refer to it by that value, so it should never change after release. The field for a different label is `displayName`:

```json
{
  "name": "expense-reports",
  "displayName": "Spend Desk"
}
```

This excerpt shows only the two relevant fields of the manifest, which lives at `.claude-plugin/plugin.json`. Because `name` is fixed once a plugin ships, anyone starting a new plugin should make it specific to their product from the first release.